Comparing local trades and contacting one takes a few pieces of information: how each is rated, how many reviews each has, and how to reach them. Claude can return these as ranked local results that include star ratings, review counts, contact numbers, direct profile links and Checkatrade badges. The plugin that supplies the results is Checkatrade, which covers tradespeople in the UK.